To find out whether deliveries are being sent to a particular organization webhook endpoint, list the endpoints with the Claude API's beta `GET /v1/organizations/webhooks` call, including `anthropic-beta: webhooks-2026-10-07`, and locate the endpoint in the `data` array. The answer is either `"enabled"` or `"disabled"`, and it is held in the `state` field. For an endpoint that Anthropic disabled automatically, the neighboring `disabled_reason` field gives the cause.